`workspace_spend_limit_updated` is an activity type in the Compliance API feed served by `GET /v1/compliance/activities`. It records that the amount of a workspace-level API spend limit was changed. The optional `limit_usd` field gives the threshold after the change and the optional `previous_limit_usd` field gives it before, both in USD cents. The object's schema name is `WorkspaceSpendLimitUpdated`.